**Q: In a test I sent bad values along with a nonexistent Bundle ID, expecting the Claude Tag API to complain about the values. I got 404 instead. Is that a bug?**

That is expected. In the Claude Tag API (beta, Claude Enterprise organizations only), a valid Bundle ID (`capp_`) returns `404` if the Bundle doesn't exist or belongs to another organization. A well-formed request gets this `404` even if it has other errors, so use one of your real Bundles to test those errors.

Bundle target IDs (`btgt_`) have their own `404` cases. A valid one returns `404` if it belongs to another Bundle, was detached, or names a channel or workspace that isn't set up in Claude Tag anymore.